Base64, URL, and `file_id` are the three ways to provide a PDF for citations in the Claude API. With base64, the encoded file travels in the request under a `source` of type `base64`. With a URL, a `source` of type `url` gives the PDF's address. With `file_id`, a `source` of type `file` points at a PDF uploaded through the Files API. In every case the `source` belongs to a `document` block with citations enabled.